# Storing conversation history in a Claude async tool loop

Async tools on the Claude Messages API let one tool call receive more than one result. A slow call first gets a *running result* (`"status": "running"`) and later a *late result* with the outcome. The feature works only on models that support async tools, and the SDK's tool runner doesn't support it, so your own loop maintains `messages`.

The end of the history decides where each new batch of results goes. When a response from Claude follows the most recent results, the batch becomes a new `user` message. When no response follows them, the batch joins that same `user` message, and a newer result for a call replaces the older one there.

Anthropic's Python SDK example implements this with a dict keyed by `tool_use_id`:

```python
last_results: dict[str, ToolResultBlockParam] = {}


def add_response(content: list[ContentBlock]) -> None:
    if content:
        messages.append({"role": "assistant", "content": content})
        last_results.clear()


def add_results(results: list[ToolResultBlockParam]) -> None:
    if last_results:
        messages.pop()
    for result in results:
        last_results[result["tool_use_id"]] = result
    messages.append({"role": "user", "content": list(last_results.values())})
```

Storing a response clears the dict, so the next results start a new message. A dict that still has entries means the last message holds results, so `add_results` pops that message and appends the merged version.

Merging happens in these situations:

* **An empty response.** A response with no content blocks is left out of `messages`, and the loop continues.
* **An early stop.** If `stop_reason` is neither `tool_use` nor `end_turn` (`max_tokens`, for example), the loop ends without storing that response.
* **An error.** The loop stops before it has stored a response.

In the last two situations, cleanup code then ends the running calls, and those final results merge into the previous results message.